Money raised from and returned to lenders and shareholders is summed as Debt Issuance minus Debt Repayment plus Equity Issuance minus Dividends. The two debt items link to the debt schedule, the equity item to balance sheet Common Stock/APIC (additional paid-in capital), and dividends to the retained earnings schedule; the total is cash from financing, or CFF. Investing activity is simpler, being minus CapEx from the D&A schedule, which yields CFI. Both definitions belong to the 3-statement-model skill's formula reference in the model-builder plugin of Anthropic's anthropics/financial-services repository.